A plugin marketplace's `credentialHelper` script in Claude Desktop on 3P receives `HTTPS_PROXY` and `HTTP_PROXY` resolved for the marketplace's host, unless the environment that starts Claude Desktop already sets proxy variables. Both are empty when the connection is direct. When a proxy is set, `NO_PROXY` lists `localhost`, `127.0.0.1` and `::1`. The script gets no proxy variables at all in two cases: every proxy for that host is a SOCKS proxy, or Claude Desktop can't resolve a proxy.